Lightweight virtual machines and operating system sandboxes are the two alternatives to containers for isolating a local Model Context Protocol (MCP) server. The first is a lightweight virtual machine dedicated to development work. The second is whatever process-sandboxing facilities your operating system provides. You may not have to set up isolation by hand, because some MCP-focused runtimes and client integrations wrap servers in containers for you. The pattern of isolating the server process matters more than which tool carries it out.